**Q: Last time our load balancer failed, Claude Code dumped raw HTML into my terminal. Does it still do that?**

Not on v2.1.281 or later. When a proxy, load balancer, or gateway answers Claude Code with an HTML error page, the message shows the status code followed by the page's title:

```text
API Error: 502 Bad Gateway
```

If the page has no title, you get the status code and its standard name instead.

What you remember is the behavior before v2.1.281. Those versions printed the page's raw markup when it had no title, and they dropped the status code when the page did have a title.